**Troubleshooting: content exists in Microsoft 365, but Claude doesn't return it**

A member has connected the Microsoft 365 connector to Claude and can see an item in Microsoft's own apps, yet Claude misses it. The likely cause depends on the kind of item.

**An email is absent from search results.** Check where the message is stored. The connector searches the primary mailbox, including its Archive folder, and shared mailboxes the user can access. The separate Online Archive mailbox, also called the In-Place Archive, isn't covered. A message that a retention policy moved there won't appear.

**A file shows up in SharePoint's search but not in Claude's.** Claude adds `isDocument=true` to each SharePoint and OneDrive file query, so it finds only files that the tenant's search index marks as documents. Files without that mark are skipped, and no error appears.

**Claude refuses to open a file or email, or a mail folder list is incomplete.** On Enterprise plans, an Owner or Primary Owner may have blocked certain Microsoft Purview sensitivity labels. The connector refuses content with a blocked label, and also content whose label it can't determine, such as a password-protected file. Those emails are left out of mail folder lists, though the member can still open the content in Microsoft 365. An Owner or Primary Owner can see the list under Blocked sensitivity labels in Organization settings > Data and privacy.

**A Teams meeting transcript is unavailable.** Holding OnlineMeetings.Read and OnlineMeetingTranscript.Read.All isn't enough, because Microsoft denies apps transcript access by default. A Teams admin opens Meetings > Meeting settings in the Teams admin center and turns on Microsoft Graph access under Transcript API access. Include speaker attribution, found under "Configure," is a separate setting that also starts off.